**Q: Checklist of metadata fields for workload authorization grants, both servers? Our token endpoint sits on a private address, if that changes anything. (Self-hosted Claude Managed Agents.)**

For these grants, which are JWTs that the deployment trades for access tokens, the authorization server's metadata needs:

- the exact `issuer`
- the JWT bearer grant type in `grant_types_supported`
- an `https` `token_endpoint` with no query

The private address does add a condition: such a token endpoint must share the host of your issuer URL.

The MCP server's metadata needs `resource` set to the URL that agents call, and the authorization server's exact issuer URL added to `authorization_servers`. Serve both documents without a redirect.